Perturb a system, measure it, analyze the data: these three activities describe most projects in the biological and chemical sciences, in the view taken by one of Anthropic's published research aids. That aid is "Intuition Pumps for Scientific Problem Ideation", a reference file of idea-generating prompts in the Bio-Research plugin's scientific-problem-selection skill, found in the knowledge-work-plugins GitHub repository. Its approach to ideation rests on this three-part picture of research.